**Five mistaken assumptions about `limited` cloud sandboxes**

These come up when teams run code in `limited` cloud sandboxes on Claude Managed Agents (beta header `managed-agents-2026-04-01`).

**"A 403 on memory means the agent has lost its memory."** Only the Claude API route is closed. Calls that create, update or delete memory stores or memories, archive a store, or redact a memory version already return 403 with any organization's key. File reads and writes in stores mounted under `/mnt/memory/` continue as each store's access mode allows.

**"Nothing can be cleaned up from the sandbox."** With a key from the session's organization, the sandbox errors do not touch archiving agents, sessions, environments or deployments, deleting sessions or environments, reading or deleting session resources, or archiving and deleting vaults and vault credentials.

**"Since deleting a credential works, I can swap it in place."** An archived or deleted credential can never be used again, and removing a vault has that effect on each credential it holds. Creating the new one from the sandbox can fail with any key. Make both calls from your own machine, CI or servers.

**"A trusted organization's routine is exempt."** When sandbox code triggers a Claude Code routine, the routine's token plays the part of the key. If another organization owns it, the request returns 403 even when you trust that organization. This error arrives in stages from December 14, 2026.

**"An access token will get through where a key does not."** Claude API access tokens fail in the same cases as API keys, and other Claude credentials from another organization fail on all the documented restricted calls. The documented calls are also not the full set that the API rejects.